A site reliability engineer is tired of re-explaining months of history every time a recurring problem flares up. Sachin Malhotra of Anthropic described his way around this in a September 2026 article. He started a long-running session in an internal version of Claude Tag, dedicated to monitoring Anthropic's test selection service. The number to watch was lag in the "listener," the component that records test results from every CI run. Whenever the listener fell more than 50,000 jobs behind, Claude pinged him and resumed their conversation on next steps. This went on for months, and Malhotra found it helpful not to have to keep reminding Claude of past efforts or context. He reported that Claude often argued for an overhaul, but the team usually settled on another patch.